`pause_turn` resumptions and `tool_result`-only follow-ups both continue an existing turn in the Claude Messages API, and that matters for the web search tool's `max_uses` cap. A request that resumes after `pause_turn`, or whose last message contains only `tool_result` blocks, inherits the count of searches made earlier in the turn. One exception applies: earlier searches that Claude ran from code execution through dynamic filtering (`web_search_20260209` and later) are left out of that count.